An agent that generates API client libraries composes a finished module, asks a stronger model for a last review, and occasionally loses everything when its session ends during the wait.

A call to the Claude advisor tool (beta, type `advisor_20260301`, header `advisor-tool-2026-03-01`) takes time, and the stream of the executor model doing the work pauses while the advisor model runs. Anthropic's suggested coding prompt therefore has the executor save its deliverable ahead of the final call. The developer puts this item in the executor's system prompt, as part of the list of moments to call the advisor:

```text
- When you believe the task is complete. BEFORE this call, make your deliverable durable: write the file, save the result, commit the change. The advisor call takes time; if the session ends during it, a durable result persists and an unwritten one doesn't.
```